**Q: Two complaints from a developer: loading a plugin with a command-line flag doesn't work, and links on web pages don't open Claude Code. Admin settings?**

Both behaviors match defaults in Claude for Government, found in the Claude Code category of the **Config** page. **Sideloaded plugins** controls whether members can load plugins, agents, or connector files with a command-line flag. It applies only to the Claude Code command-line tool, and its default is **Blocked**.

**Opening from the browser** controls whether Claude Code sets itself up to open from links in web pages and editors, with a prompt filled in. It also defaults to **Blocked**. While Claude Code is in early access, these settings appear once your agency has access.